**Listing models gave me an HTTP 400. Where do I look to see why, and are there errors specific to this call?**

Read `error.details.error_code` in the response body. The Claude API's List Models endpoint (`GET /v1/models`) documents two codes that appear there, and both arrive with HTTP status 400:

- `claude_code_key_creator_not_member`
- `organization_on_hold`

Because they share a status, the status alone won't tell you which one you hit, so branch on the code value. These two are in addition to the general HTTP errors that any Claude API method can return, and your handler should still have a path for failures that match neither code.